Oskar's security product has a feature for attack simulation. His first draft assumes that Anthropic's access levels form a ladder, so a customer with the top letter unlocks everything below it. It also raises an error on any letter it does not know.

Both assumptions are wrong for the Cyber Verification Program. On a Claude API user profile, the record of an end customer, the program's tiers appear in the `programs.cyber.tiers` map: `a` is Specialized Access, `b` is Red Team Access and `c` is Defense Access. No tier implies another, so the code reads the one it needs. Anthropic may add tiers, so unrecognized keys are ignored.

```python
# profile: parsed JSON of a retrieved user profile
cyber = profile["programs"]["cyber"]
tier = cyber["tiers"].get("b") if cyber else None
red_team = tier is not None and tier["status"] == "active"
```

A list response gives `{}` for `tiers`. The `programs` field is absent under `user-profiles-2026-09-04` and earlier beta headers.